**`Enabled` and the `anthropic.Bool` helper**

`Enabled` is the field of `anthropic.CitationsConfigParam`, in the Anthropic Go SDK, that turns citations on for a Claude API search result (a block of text the developer retrieved). Its value is supplied through the `anthropic.Bool` helper, giving `anthropic.CitationsConfigParam{Enabled: anthropic.Bool(true)}`. That config belongs to the individual block: it is assigned to the `Citations` field of a `SearchResultBlockParam`.

```go
anthropic.ContentBlockParamUnion{OfSearchResult: &anthropic.SearchResultBlockParam{
    Source:    "https://docs.example.com/billing",
    Title:     "Billing",
    Content:   []anthropic.TextBlockParam{{Text: "Invoices are issued on the first of the month."}},
    Citations: anthropic.CitationsConfigParam{Enabled: anthropic.Bool(true)},
}}
```